**Do I need to normalize bare domains in two places?** *Feels redundant to do it in both the policy and the driver.*

Yes, do it in both. With the browser toolset (beta, in Anthropic's Python and TypeScript SDKs), a supported model such as `claude-opus-5-6` can omit the scheme and send `example.com`. Your URL policy should add `https://` before reading the host. The driver's `navigate` then receives the URL as Claude wrote it, without the policy's fix, so it must apply the same test. That way the browser opens the URL the policy checked. A shared Python helper works:

```python
import re

SCHEME_PREFIX = re.compile(r"[a-z][a-z0-9+.-]*:", re.IGNORECASE)


def with_scheme(url: str) -> str:
    return url if SCHEME_PREFIX.match(url) else f"https://{url}"
```

In `navigate`, handle `"back"`, `"forward"`, and `"reload"` before calling it.